**Can the start and end of my time window be the same instant when listing Compliance API local sessions?**

Only with one pairing. On `GET /v1/compliance/apps/sessions/local` (Claude Enterprise; it lists sessions run on users' machines), identical values are accepted when the lower bound is `created_at.gte` and the upper bound is `created_at.lte`:

```
created_at.gte=2026-07-09T14:02:11Z
created_at.lte=2026-07-09T14:02:11Z
```

Swap in `created_at.gt` or `created_at.lt` on either side with equal timestamps and the request fails with 400 Bad Request. The general rule, whenever both a lower and an upper bound are present, is that the upper bound must come after the lower one. A reversed range also returns 400.